**Q: What date filters does the Claude API's compliance chat list have, and are the bounds inclusive?**

`GET /v1/compliance/apps/chats` has two time filters, `created_at` and `updated_at`, and you pick the inclusivity. Each takes `gt` (after), `gte` (at or after), `lt` (before) and `lte` (at or before), given as RFC 3339 date-times. This request covers chats created in January 2026:

```http
GET /v1/compliance/apps/chats?created_at.gte=2026-01-01T00:00:00Z&created_at.lt=2026-02-01T00:00:00Z
```

Two restrictions apply. Combining `updated_at.*` filters with `user_ids[]` is deprecated and rejected after 2026-09-22. On org-wide queries, which omit `user_ids[]`, the filter must match the sort key, so `updated_at.*` needs `order_by=updated_at`.